Each local MCP server copied into Claude Desktop once waited until the user confirmed its command and settings. From v2.42304.0 (2026-10-15), Claude adds the servers unprompted and starts the ones that had been on. Also without a prompt, it installs allowed desktop extensions and uploaded plugins, and uploads skills that grant tools or declare hooks if the organization permits skill creation. None of this happens for organizations under the HIPAA restriction. The behavior belongs to the import from Claude (third-party), and only where device management turned that import on.